**My agent dives straight into code on big tasks and picks a poor approach. Does Claude Managed Agents have a way for it to get a planning opinion from another model without ending its turn?**

Yes, through the advisor. In Claude Managed Agents (beta), an advisor is a model that the session's primary thread, the one running your main agent, can consult in the middle of a turn for strategic guidance. Planning an approach is one of its intended uses, along with getting unstuck and having work reviewed before finishing. You configure it on the agent, as the `advisor` member of the `multiagent` block:

```json
"multiagent": {
  "type": "multiagent_20261001",
  "advisor": {"type": "enabled", "model": "claude-opus-5-6"}
}
```

The advisor's model has to be at least as capable as the agent's own model, or saving the agent returns a 400.